**Q: Anthropic maintains the built-in Agent Skills like `xlsx`, so they're frozen and I can leave `"latest"` in production, correct?**

They aren't frozen. Anthropic releases new versions of its pre-built Agent Skills as updates are made, and a Messages API request that sets `version` to `"latest"` or omits it uses the newest version of the Skill. If your application needs stable behavior, specify an exact version. For Anthropic Skills that is a date-format string such as `20251013`.

This Python `container` value shows the shape, with the date as an example of the format:

```python
container = {
    "skills": [
        {"type": "anthropic", "skill_id": "xlsx", "version": "20251013"}
    ]
}
```

The request also needs the code execution tool, since Skills run through it.